# Code review: an unbounded Opus 5 audit in the TypeScript Agent SDK

The application under review runs Claude Opus 5 through the TypeScript Claude Agent SDK. The excerpt shows the options that bear on subagents, the separate agent instances Claude spawns with the Agent tool.

```typescript
options: {
  allowedTools: ["Read", "Grep", "Glob", "Agent"],
}
```

**Comment 1: nothing steers delegation.** The query sets no `systemPrompt`. In that case, as with a custom prompt, Claude Code doesn't build its own system prompt, and its Opus 5 line about not calling the Agent tool unless asked is missing. Copy the delegation instruction from the Opus 5 prompting guide into your prompt.

**Comment 2: add hard limits too.** That instruction merely steers Opus 5, and so does the line in the `claude_code` preset. Depth, concurrency and spend caps hold no matter how Claude delegates, because Claude Code enforces them. On TypeScript SDK v0.3.219 or later (earlier releases lack some limits or default differently):

```typescript
options: {
  allowedTools: ["Read", "Grep", "Glob", "Agent"],
  env: {
    ...process.env,
    CLAUDE_CODE_MAX_SUBAGENT_SPAWN_DEPTH: "1",
    CLAUDE_CODE_MAX_CONCURRENT_SUBAGENTS: "5",
  },
  maxBudgetUsd: 5,
}
```

Spreading `process.env` keeps variables like `PATH`, since `env` replaces the subprocess environment in TypeScript.

**Comment 3: consider the scale.** Subagents suit a handful of delegated tasks in a turn. Should the audit grow to coordinate dozens to hundreds of agents, switch to a dynamic workflow. The `Workflow` tool puts orchestration in a script that the runtime runs outside the conversation context. It needs TypeScript Agent SDK v0.3.149 or later, and adding `Workflow` to `allowedTools` auto-approves its runs.